Which endpoint failed determines how to repeat an upload whose skills the Claude Plugins API did not finish registering with claude.ai. A version upload is simply sent again unchanged, once any `retry-after` delay in the response has elapsed; the first copy is stored under `details.plugin_version_id`. A plugin creation must not be repeated, since the plugin was made and a second create meets `409 plugin_name_taken`. There, the files go up as a new version of the plugin named in `details.plugin_id`. Both paths follow a `registration_pending` error, from Create a version and Create a plugin respectively.